Microsoft Foundry (hosted on Azure) offers keep-tail compaction in beta on the Messages API, with the shortest model list of any supported platform. The feature summarizes older turns and sends recent turns word for word after the summary. Supported there are Claude Opus 5.5, 5 and 4.8; Claude Sonnet 5.6, 5.5 and 5; and Claude Haiku 5.5. The list contains no Claude Fable or Claude Mythos models.